One search of the codebase tells you whether request speed matters in a move from Claude Opus 4.8 to Claude Fable 5.2:

```bash
grep -rn "speed" .
```

If no Messages API request sets `speed: "fast"`, nothing changes, since the feature must be opted into. A request that does set it fails with an error on Claude Opus 4.8, so a retry routed to that model must omit `speed`. On Claude Fable 5.2, the same request can run at different prices. Delete the field unless you intend to use that feature, which is fast mode.